**Child safety program architecture in Anthropic's developer guidance**

Anthropic's child safety guidance for developers says that a child safety program has no single correct architecture. Four things determine the viable approach: the platform, its size, the surfaces where users can engage, submit or generate content, and the jurisdiction. The guidance points to outside organizations whose resources many platforms use as a starting point, but Anthropic does not require developers on its API to use any specific vendor or program.